A library catalog written in Java needs book details extracted from donation emails. The developer has a `Book` class and has been pasting its field names into the prompt, hoping Claude echoes them correctly.

Structured outputs constrain Claude's response to a schema, and the Claude Java SDK accepts the class itself. Start with `MessageCreateParams.builder()` and pass the class to `outputConfig()`. From there the types become generic: the builder produces a `StructuredMessageCreateParams<T>`, and `client.messages().create(params)` gives back a `StructuredMessage<T>`, with `T` being the class that was passed in.

```java
static class Book {
    public String title;
    public String author;
}

void main() throws Exception {
    AnthropicClient client = AnthropicOkHttpClient.fromEnv();

    StructuredMessageCreateParams<Book> params = MessageCreateParams.builder()
        .model(Model.CLAUDE_OPUS_5_6)
        .maxTokens(1024)
        .addUserMessage("Extract the book: I am donating Middlemarch by George Eliot.")
        .outputConfig(Book.class)
        .build();

    StructuredMessage<Book> response = client.messages().create(params);
}
```

The class must be top-level or a `static` nested class.